**How strict is `axt-verify` about the shape of an event? One of my rows has a number where a string belongs.**

It is strict enough to fail that row if the field is a documented one. `axt-verify` checks the Access Transparency transparency log (beta) by rebuilding each event's leaf, its entry in the log, from the event's fields. When the leaf cannot be rebuilt, the tool exits with status `1`, a verification failure. Examples of malformed events include a documented field that is not a string, a field name that occurs twice, a missing `type`, and a `type` that is an unrecognized variant of an Access Transparency type. That last case differs from a row of some other activity type, which `events FILE` skips without failing.